# Design note: storing unified-mode and Claude Tag metrics

**Context.** A reporting database loads date-range results from the Claude API's List User Activity endpoint, `GET /v1/organizations/analytics/users`, open to Claude Enterprise organizations with a `read:analytics` key. Two optional objects need a home. `chat_cowork_unified_metrics` holds activity from the time a member had Chat and Cowork unified (Cowork's features inside claude.ai chat) turned on, and is omitted where that mode is not available. `claude_tag_metrics` holds Claude Tag activity in Slack.

**Reuse the Cowork definitions.** The `sessions` part (`AnalyticsChatCoworkUnifiedSessionsMetrics`) reports Cowork session activity under the unified mode, and each field measures what its namesake in `cowork_metrics` measures. The column descriptions can be shared, with a flag for the origin.

**Reuse chat definitions field by field.** Within `chat`, `shared_conversations_viewed_count`, `distinct_skills_used_count`, `distinct_projects_used_count` and `distinct_projects_created_count` match the same names in `chat_metrics`. Fields such as `message_count` have their own definitions.

**Label precision.** Mark `chat.distinct_projects_created_count` and `sessions.artifacts_created_count` as exact over a range: each creation falls on one day only, so summed daily values equal the distinct creations in the window. Mark as approximate (typical error under 2% in date-range mode) the `chat` counts of distinct files uploaded, projects used and skills used, the `sessions` counts of distinct connectors, plugins, sessions and skills, and `sessions.sessions_with_file_edits_count`. These columns must accept null, which aggregated rows return where a distinct count cannot be computed.

**Add no reconciliation check for Claude Tag.** The object covers only users who linked a Claude account and is absent on deployments without Claude Tag reporting. Unlinked Slack users show up solely in the `/summaries` Claude Tag counts, so row totals will not match them.